One permission covers the organization endpoints of the Claude Compliance API, the settings endpoint included: `read:compliance_org_data`. A key needs it to call:

```text
GET /v1/compliance/organizations/{organization_id}/settings
```

When the call is refused for scope, the `Needed one of:` list shows `read:org_audit` as an alternative. A developer looking for a settings-specific option while creating a key will not find one, because `read:compliance_org_settings` has been retired. It can't be chosen or granted, and carrying it authorizes nothing.